`AnthropicSelfHostedEnvironmentAccess` is the managed policy that Managed Agents self-hosted workers need on Claude Platform on AWS. A worker authenticates with either IAM/SigV4 (AWS identity with signed requests) or an AWS-Console API key, and the policy is needed in addition. Console-generated environment keys don't work against the AWS endpoint, which makes worker authentication one of the three Managed Agents differences from the first-party Claude API.